**Personal and organization accounts on one email address in Claude**

A personal Claude account is the account you signed up for yourself, on a Free, Pro, Max, or Ultra plan. An organization account is the one you get in your organization's Team or Enterprise plan. Both can be tied to the same email address at once. Sharing an address doesn't merge them: each account has its own separate chats and projects, and you reach them by switching to that account. Unless an Enterprise admin has claimed your personal account through domain claiming, you can keep both accounts and nothing changes.